For a meal-planning app, a fast model writes the weekly menu and a smarter model suggests how to balance it. The developer needs only brief direction from the smarter model and wants a ceiling on how much it produces each time it is asked.

The app uses the advisor tool (beta), a server-side Claude API tool that lets the request's model (the executor) consult a higher-intelligence model (the advisor). The optional `max_tokens` field inside the tool definition bounds the advisor's total output for each call. The total covers thinking plus text, so the number has to leave room for both.

```json
{
  "type": "advisor_20260301",
  "name": "advisor",
  "model": "claude-opus-5-5",
  "max_tokens": 1500
}
```

The value 1500 is an example. The bound applies per advisor call, while the separate `max_uses` field caps how many consultations a request gets.